# `CONNECTORS.md` and `.mcp.json` Compared

Two files in the `engineering-workflow` example plugin deal with external tools. The example comes from the create-cowork-plugin skill in Anthropic's knowledge-work-plugins repository, and the two files describe the tools at different levels.

**`CONNECTORS.md` works by category.** It states that plugin files use `~~category` as a placeholder for whatever tool the user connects in that category, and that plugins are tool-agnostic. Its table lists three placeholders:

| Category | Placeholder | Included servers | Other options |
| --- | --- | --- | --- |
| Project tracker | `~~project tracker` | Linear | Asana, Jira, Monday |
| Chat | `~~chat` | Slack | Microsoft Teams |
| Source control | `~~source control` | GitHub | GitLab, Bitbucket |

**`.mcp.json` names concrete servers.** Under the `mcpServers` key it declares three entries, each with a `type` and a `url`:

```json
{
  "mcpServers": {
    "linear": {
      "type": "sse",
      "url": "https://mcp.linear.app/sse"
    },
    "github": {
      "type": "http",
      "url": "https://api.githubcopilot.com/mcp/"
    },
    "slack": {
      "type": "http",
      "url": "https://slack.mcp.claude.com/mcp"
    }
  }
}
```

**Where they line up.** The three servers in the JSON file are the same three products found in the Included servers column: Linear, Slack and GitHub. The products under Other options, such as Jira, Microsoft Teams and GitLab, appear only in the Markdown table and have no entry in the example `.mcp.json`.

**Where they differ.** The Markdown file is documentation written as prose and a table, and it contains no URLs. The JSON file contains no placeholders or categories. It also records each server's type, which is `sse` for `linear` and `http` for both `github` and `slack`.